**Dynamic workflows for checking many claims**

A dynamic workflow is a Claude Code feature in which Claude writes a JavaScript script that spawns and sequences subagents. It fits a job like fact-checking ten claims better than a single agent does. One agent piles every source document into its context and starts skimming, by about claim 7 in the Claude Cookbook's ten-claim example. Telling it to "double-check your findings" adds only an instruction, which gets skipped under context pressure. In a workflow, verification is structural because the script's control flow runs it. The tradeoff is that many subagents use substantially more tokens.